**Can two endpoints point at one address, or at an IP?**

Neither works for Claude API organization webhooks, a beta feature. An address can't be shared by two enabled endpoints in the same organization, and its host has to be a public domain name instead of an IP address. Plain HTTP is ruled out as well, along with any port other than 443, since delivery requires HTTPS on that port. These constraints apply to the endpoint's `url` field, a string such as `https://example.com/anthropic-webhooks`.